A long background output file from Claude Code's `claude mcp serve` can defeat a plain `Read` call, which returns the first page or fails past the size limit. Yet the completion marker you added (for example `npm test; echo DONE`) sits at the end. Two calls reach it regardless of file size. A one-line read, with both paging arguments at `1`, reports `totalLines`. A second read starting at `totalLines` minus nine for `10` lines returns the final ten. Those paging arguments are `offset` (where to start) and `limit` (how many lines).